**Is IAM enforcement all-or-nothing per Claude Console page? I'm mapping permissions for Claude Platform on AWS.**

No, five pages are split. IAM actions govern the parts that use the AWS gateway, and the remaining parts go straight to Anthropic without IAM action checks.

Two pages are mostly behind the gateway:

- **Workspaces**: everything except spend limits.
- **Agents**: everything except the **Observability** tab.

Three are mostly outside it, with one element that uses the gateway:

- **Rate limits**: the **Request higher limits** button.
- **Agents overview**: the list of agents.
- **Compliance**: the **Compliance API** toggle.

For these five, give each element its own line in your map rather than one line per page.